"How do we know they got it?" asks the product manager of a pet-care question-and-answer app. Her developer has been saving screenshots of each successful upload of the team's findings, but an upload shows only that the file reached the team's own bucket.

Enterprise Frontier Safeguards, which is in beta, gives a real confirmation. The findings are a response file for a Safety Case, Anthropic's request to investigate a set of messages. When Anthropic reads a valid response, it rewrites the Safety Case file, and the field to look at is `status.reason`. These values confirm receipt:

```json
{
  "status": {
    "type": "closed",
    "reason": { "type": "responded" }
  }
}
```

The developer can record a case as received when `status.reason.type` equals `responded`. `status.reason` is sometimes `null` even though Anthropic has the response; on Claude Platform, the Safety Cases API always gives a reason.